**Lab exercise: configure context editing in C# in four steps**

*Goal.* Send a Claude API request from the Anthropic C# SDK that uses context editing, a beta feature configured here with the clear-tool-uses edit `BetaClearToolUses20250919Edit`.

*Step 1.* Import `Anthropic.Models.Beta.Messages` and plan to call `client.Beta.Messages.Create`, since context editing is served on the beta endpoint.

*Step 2.* Set the beta flag to `context-management-2025-06-27`. The flag `compact-2026-01-12` is for a different edit, the compaction type `BetaCompact20260112Edit`, so it does not belong in this exercise.

*Step 3.* Start with the edit alone. Its settings are optional, so an empty constructor call is a valid configuration:

```csharp
Betas = ["context-management-2025-06-27"],
ContextManagement = new BetaContextManagementConfig
{
    Edits = [new BetaClearToolUses20250919Edit()]
},
```

*Step 4.* Add the three settings one at a time inside the edit's initializer, compiling after each:

```csharp
Trigger = new BetaInputTokensTrigger(30000),
Keep = new BetaToolUsesKeep(3),
ClearAtLeast = new BetaInputTokensClearAtLeast(5000)
```

Notice that every setting has its own small class. `Trigger` and `ClearAtLeast` use classes named for input tokens, while `Keep` uses one named for tool uses.

*Extension.* Two other features share the beta path and make good follow-up practice. Build a task budget by creating a `BetaOutputConfig` with `TaskBudget = new BetaTokenTaskBudget { ... }`. Then locate the advisor tool's class, `BetaAdvisorTool20260301`. Both are sent through `client.Beta.Messages.*`, exactly like the context editing request above.

*Check your work.* The edit sits in `Edits`, the config is assigned to `ContextManagement`, and the flag names context management.